A Privacy Impact Assessment (PIA) written in house format is what `/privacy-legal:pia-generation` produces in Claude for Legal. The question of whether a use case calls for a PIA, calls for a GDPR data protection impact assessment (DPIA), or may simply proceed is determined by `/privacy-legal:use-case-triage`. Anthropic's privacy-legal plugin in anthropics/claude-for-legal contains both commands, and the attorney using them remains responsible for the legal positions taken.